**OpenTelemetry collector setting in the Enterprise Admin Console**

An OpenTelemetry collector for Claude Desktop can be configured on the **Telemetry & updates** page of the Enterprise Admin Console, the same page that holds the telemetry switches. The collector's endpoint must be an `https://` endpoint. The OpenTelemetry export from users' apps goes only to that collector, and Anthropic doesn't store it.